The settlement-acceptance gate in the `matter-update` skill of the claude-for-legal litigation-legal plugin applies to Strategy updates in which the company is accepting a settlement offer, executing a settlement agreement or authorizing acceptance in principle. Merely logging an offer or a counter does not trigger it. Where it applies, Claude is told not to log the acceptance, and not to flip materiality on the basis of acceptance, without an explicit yes.